Freedom-to-operate research on a confirmed product and the countries it targets is handled by one skill in Patsnap's plugin for Claude, the Patsnap IP Plugin. Candidate patents are screened, and the decision about which ones go into claim analysis is left to the user. The skill also builds claim charts. Patsnap names this skill ip-fto-search, with FTO standing for freedom to operate.